**Q: I'm trying out the docker-memory sandbox demo from claude-quickstarts, and one thing worries me. If a session dies halfway through, I assume the SDK just drops whatever the agent wrote to memory since the last sync. Is that right?**

No, the Python SDK makes an attempt to send those edits. In the docker-memory demo, the SDK's `EnvironmentWorker` syncs the container's memory directory with the memory store on the server. A session that ends cleanly gets one final reconcile of that directory against the server. A session that dies mid-run gets a bounded push-only flush instead. Push-only means that local changes go up and nothing comes down. The flush is also limited, so it is a narrower step than the full reconcile that a clean end receives.